CIOs and IT leaders evaluating Claude Science, Claude.ai, or Claude Cowork may need to know who Anthropic's subprocessors are. Anthropic answers by pointing to a published list that is kept current and is revised whenever its contents change. That list of Anthropic subprocessors is found at trust.anthropic.com.